# Plugins in third-party Claude Desktop deployments: supply, consent and tool calls

Two Claude Desktop releases in November 2026 changed how plugins arrive and act in third-party (3P) deployments.

**Supply.** Version 4.23118.0 (2026-11-05) removed `organizationPluginsUrl`, and the removal was marked as breaking. Plugins that the key had installed stopped loading, even on devices where the key remained set. An organization that still needs those plugins offers them through `allowedPluginMarketplaces`. A second route opened in the same release: with `claudeAiImport.enabled`, Import began bringing uploaded plugins from a Claude Desktop export that the user confirms is their own, together with projects, memory, scheduled tasks, saved skills and some preferences. Imported plugins, skills and tasks arrive turned off, whereas memory and preferences apply at once.

**Consent.** The same version added a confirmation before a person adds, uploads or turns on a plugin that the organization did not provide. It also added sign-in for a plugin's own connector in Cowork and Chat, and a single sign-in covers all of the person's tasks, chats and scheduled tasks.

**Tool calls.** A mod is a plugin's own code, and it can call tools without Claude making the call. Version 4.23118.1 (2026-11-09) changed these calls so that they never show an approval card. Where only the user's approval or Auto mode would have stopped such a call, it now runs, and this includes connector tools that have no `toolPolicy` entry. A mod's call to a tool set to `ask` is refused.